**Mutation order in tres-invoice-bill-matching**

The `tres-invoice-bill-matching` skill, part of the TRES Finance plugin for Claude Code, runs its TRES GraphQL mutations in a fixed order once the user confirms, and has Claude report the result of each:

1. `matchApAr`, which links the sub-transaction to the ERP invoice or bill, always runs.
2. `setManualFiatValue` runs only if the user opted in to fiat alignment.
3. `syncSpecificTransactions`, which pushes the transaction to the ERP, runs only after Claude asks the user and gets a yes.